A data engineer at a weather-analytics firm wants the Anthropic command-line tool on a shared Linux box where he has no administrator rights. He also wants the build pipeline to get one fixed version each time it runs.

The install script for `ant`, the CLI for the Claude API, covers both needs. It works on Linux, WSL and macOS, requires no sudo, and fetches the latest release:

```sh
curl -fsSL https://platform.claude.com/install/ant.sh | sh
```

Upgrading uses that same line: running it again brings the installation up to date.

For the pipeline, he ends the command with `sh -s X.Y.Z`, substituting the version number he wants to pin:

```sh
curl -fsSL https://platform.claude.com/install/ant.sh | sh -s X.Y.Z
```

His own account tracks the newest release, and the builds stay on the chosen one.